**Our system prompt includes a promo code Claude is told never to reveal. Could we show users the compaction summary as a chat recap?**

Don't display it to end users, because a summary can still contain confidential values. On-demand compaction (Claude API beta `compact-2026-09-04`) does try to protect them on Claude Opus 5.6 and Claude Sonnet 5.6. On those two models, the default summarization prompt tells Claude to omit values that your system prompt or system messages mark as not to be revealed. It also tells Claude to retain the rule guarding each value, and it permits the summary to include things the user shared.

A custom `instructions` string replaces that default prompt entirely, so write the same three directions into your own text.